**I tested `claude plugin install` on a laptop with no SSH key and it worked, so I'm dropping `CLAUDE_CODE_PLUGIN_PREFER_HTTPS=1` from our setup doc. Any reason not to?**

Keep it in. Your test passed because the shell command can recover by itself for a plugin with a `github` source, switching to HTTPS and printing:

```text
SSH not configured, cloning via HTTPS
```

The `/plugin` command inside a Claude Code session has no such fallback. Anyone without a GitHub SSH key who installs or updates the plugin from within a session will see it fail unless `CLAUDE_CODE_PLUGIN_PREFER_HTTPS=1` is set. A successful shell install doesn't show that in-session installs and later updates will work for those users.